Basel backtesting, including the traffic light approach, is among the market-risk tasks handled by one skill listed in the Claude marketplace. Also on its list are value at risk (VaR) in historical, parametric and filtered forms, Expected Shortfall, stress tests, Greeks and attribution of profit and loss (P&L). The listing for the Pyvar Market Risk plugin claims this coverage for the skill it includes, `pyvar-market-risk`.